Requests, assigned tasks, unanswered questions and review requests are what a reader can most directly act on after time away or at the start of a day. For that reason they lead the summary, above decisions and project updates. The ordering is fixed rather than optional: "Action items should always be listed first" is how the rule reads in the digest skill, the part of the Enterprise Search plugin in Anthropic's anthropics/knowledge-work-plugins repository that has Claude produce daily or weekly digests.